Months ago, Rafael put a long-lived key in his environment for Claude Code. Today every request fails with `403 Forbidden`, and logging in to AWS again changes nothing.

Rafael uses Claude Code on Claude Platform on AWS, the Anthropic-operated Claude API with AWS authentication. When `ANTHROPIC_AWS_API_KEY` holds a workspace API key, that key takes precedence over SigV4, the signing of requests with AWS credentials. His fresh login is being ignored for that reason.

He has three things to consider. First, the principal that uses the key also needs the `aws-external-anthropic:CallWithBearerToken` action. Second, a stale key can be regenerated in the AWS Console under **Claude Platform on AWS → API keys**. Third, if he would rather use his AWS login, unsetting the variable makes Claude Code fall back to his AWS credentials:

```bash
unset ANTHROPIC_AWS_API_KEY
```